**Knowing when to leave a Claude API tool loop**

A Python program that calls Claude in a loop and runs tools for it must decide after every reply whether to continue or stop. It should continue while Claude is asking for a tool and break out once Claude is finished. The response message carries that signal in one field, `stop_reason`, which the Claude API sets to `"tool_use"` for a reply that requests a tool call.

```python
while True:
    response = chat(messages, tools=[get_current_datetime_schema])  # your own helper and tool schema
    if response.stop_reason != "tool_use":
        break
    # otherwise run the tools and continue
```